"Parent organization" names the level above individual Claude organizations. A company with Claude Enterprise normally has one, and it holds linked organizations of either kind: Claude Console organizations, for building with the Claude API, and Claude Enterprise organizations, for Claude apps such as claude.ai. Single sign-on is set up on the parent and serves all of them. A Claude Console organization can also exist by itself, with no parent.